**Q: How do I pull only the Zoom sign-ups that are still awaiting a decision?**

A: Call `GET https://api.zoom.us/v2/meetings/{meetingId}/registrants?status={status}` with the status set to `pending`. The other two values are `approved` and `denied`. The people who registered come back in the `registrants` field of the response. This helper comes from the Meeting Automation guide in the Zoom plugin, a partner-built Claude plugin in Anthropic's knowledge-work-plugins repository. It defaults to `'approved'`, so pass `'pending'` as the second argument for your case.

```javascript
async function listRegistrants(meetingId, status = 'approved') {
  // status: 'pending', 'approved', 'denied'
  const response = await axios.get(
    `https://api.zoom.us/v2/meetings/${meetingId}/registrants?status=${status}`,
    { headers: { 'Authorization': `Bearer ${accessToken}` }}
  );
  
  return response.data.registrants;
}
```